**Q: Which log messages prove that workload authorization grants came up properly?**

Restarting your self-hosted Claude Managed Agents servers is the final operator step in setting up workload authorization grants (beta), the feature that gets each agent an OAuth access token for a protected MCP server. After the restart, every server must log all three of these:

- your `mcp.allowed_hostnames` list
- `workload authorization grants are signed`
- `cma-server listening`

Read each server's log separately, because the requirement applies to each one. If the logged host list isn't what you put in the settings file, see whether `CMA_MCP__ALLOWED_HOSTNAMES` is set. That variable overrides the file, even when it's empty.